**How to ship an OFL font with an application**

These steps follow the SIL Open Font License (OFL) Version 1.1, the license that the THIRD_PARTY_NOTICES.md file of Anthropic's anthropics/skills repository reproduces for fonts such as Work Sans. The license calls the licensed files "Font Software", the components as the Copyright Holder(s) distributed them the "Original Version", and a derivative a "Modified Version".

1. Package the font with software. Condition 2 lets Original or Modified Versions be bundled, redistributed and/or sold with any software, so a paid application may include the font.

2. Do not sell the font alone. Under condition 1, neither the Font Software nor any of its individual components may be sold by itself, and this holds for Original and Modified Versions alike.

3. Put the copyright notice and the license in every copy. Condition 2 makes bundling depend on this and accepts three forms: stand-alone text files, human-readable headers, or the appropriate machine-readable metadata fields within text or binary files. Metadata fields qualify only as long as the user can easily view them.

4. Leave the font under the OFL. Condition 5 says that the Font Software, modified or unmodified, in part or in whole, must be distributed entirely under this license and must not be distributed under any other. Documents created using the Font Software are outside this requirement, so a report set in Work Sans does not have to carry the OFL.

5. Check every condition before release. The termination clause reads: "This license becomes null and void if any of the above conditions are not met." A copy shipped without the copyright notice fails condition 2, and one unmet condition is enough to trigger the clause.